**Establishing the basics before an earnings preview**

Before analyzing a company's upcoming earnings, an analyst needs its industry, market cap, business description, next report date and fiscal quarter name. Four calls supply that groundwork, made after the ticker is read from `$ARGUMENTS` and `mkdir -p /tmp/earnings-preview` has been run:

```
get_latest()                          # current reporting period
get_info_from_identifiers             # market cap, industry
get_company_summary_from_identifiers  # business description
get_next_earnings_from_identifiers    # earnings date, fiscal quarter name
```

This sequence is Phase 1 (Company Profile & Setup) of `earnings-preview-single`, a skill for Claude in the S&P Global plugin published in anthropics/financial-services.